**Q: To move my desktop automation agent to Claude Fable 5.2, is swapping the computer tool's type string enough?**

No, the agent loop needs work as well. Claude Fable 5 accepts a `tools` entry of type `computer_20251124` with its beta header. On Claude Fable 5.2, that entry returns a 400 error on every platform except Amazon Bedrock.

The migration has two steps. First, declare the computer use toolset, `computer_toolset_20260801`, in place of `computer_20251124`. Second, update your agent loop, the code that handles the model's computer use calls, so that it works with the toolset. Schedule both before you point the agent at `claude-fable-5-2` on the Claude API or any other platform besides Amazon Bedrock.